**Q: I'd like to see which destinations a vault secret actually gets inserted for. Does the Anthropic Terraform provider show that anywhere when it lists credentials?**

For environment-variable credentials, it appears under `items.auth.environment_variable.networking` in the `anthropic_beta_vault_credentials` data source (provider `anthropics/anthropic`, public beta). That attribute describes the outbound hosts the secret value is substituted on, and it has two nested attributes, `limited` and `unrestricted`. The `limited` attribute contains `allowed_hosts`, a List of String giving the destination hosts of the outbound requests that the credential's secret is substituted into. The `unrestricted` attribute has no attributes of its own. Both are read-only.